**Q: I want our people to stop sending thumbs ratings to Anthropic from our Claude Console organization. Which way does the toggle go, and what if we decide to allow it?**

To stop members of your organization from submitting thumbs up / thumbs down feedback to Anthropic, toggle the feedback switch off. To allow that feedback, toggle the switch on. The same switch handles both choices, and an Admin of the Claude Console account manages it. Go to the Data retention page at platform.claude.com/settings/privacy, find Usage data and feedback, and set the switch to the position you want.